Defining an agent for Claude Managed Agents on Amazon Bedrock with the beta Anthropic Terraform provider involves two details. The model value takes the form `us.anthropic.claude-sonnet-5-5`, which is an inference profile ID. Access to a memory store has to be added through the agent's `tools`, by including the memory toolset entry:

```hcl
{ memory_toolset_20261030 = {} }
```